**Q: What does a Python handler for Claude's Text Editor Tool look like?**

Check the tool name, read the `command` field, and dispatch to your own file functions. This example is for Claude 4 and later models (version `text_editor_20250728`), where the tool name is `str_replace_based_edit_tool`:

```python
def run_tool(tool_name, tool_input):
    if tool_name == "str_replace_based_edit_tool":
        command = tool_input.get("command", "")
        if command == "view":
            path = tool_input.get("path", "")
            return text_editor_tool.view(path)
        elif command == "str_replace":
            path = tool_input.get("path", "")
            old_str = tool_input.get("old_str", "")
            new_str = tool_input.get("new_str", "")
            return text_editor_tool.str_replace(path, old_str, new_str)
        # ... handle other commands
```

Here `text_editor_tool` is your own implementation object, since Claude includes only the tool's schema. The snippet is a partial structure: add branches for `create` and `insert` so that all four commands are handled.